Eligibility for Enterprise Frontier Safeguards (EFS) through a platform is limited to customers who have a direct agreement with that platform. Anyone lacking such an agreement is handled as a customer without EFS. A platform may also have its own eligibility criteria that Anthropic approved in writing. Where those exist, they are applied first, and the match against Anthropic's eligibility list comes afterward.